**System message with `output_config`**

A system message carrying `output_config` sets a new effort level from inside the `messages` array of a Claude API request. Its `content` is an empty list:

```json
{"role": "system", "content": [], "output_config": {"effort": ...}}
```

Appended after the cached prefix, it replaces an edit to the top-level effort setting, which would invalidate the messages cache. The form is in beta, behind the header `mid-conversation-output-config-2026-07-01`. It works on Claude Fable 5.1 and 5.2, Mythos 5.1 and 5.2, Opus 5, 5.5 and 5.6, Sonnet 5.5 and 5.6, and Haiku 5.5 (thinking on only).